Maintaining a small bike-rental booking backend alone, a developer asks Claude Fable 5.2 to add a weekend rate. The model slots the rate into the existing pricing function, awkward as it is, and mentions a date-rounding bug two lines away without touching it. She would have welcomed both a cleanup and the fix.

Her prompt never said whose code this was, and with Claude Fable 5.2 that detail matters. Anthropic's testing on small coding tasks found that when a prompt was silent about ownership, the model leaned toward extending the structure already there and reporting neighboring problems rather than repairing them. The remedy is to say in the prompt who owns the code: in her case, that the repository is hers. Prompts carried over to Claude Fable 5.2 from earlier models are worth checking for this omission.